A warehouse inventory team wants an exhaustive audit of its service, followed by a short recap. Their current script starts a fresh conversation for the recap and pastes the findings in.

Claude Platform's orchestration mode example does both in one session. Orchestration mode is a switch, built in your own code, that makes delegation to parallel subagents the default. In the Python example, the `ModeAgent` class holds the conversation and starts with the mode on:

```python
MODEL = "claude-opus-5-6"
task = "Audit this inventory service for bugs."

agent = ModeAgent(MODEL)
print(agent.turn(task))
agent.set_mode(False)
print(agent.turn("Briefly summarize what you found above, no fan-out needed."))
```

After `set_mode(False)`, an exit notice goes out as a mid-conversation system message placed after the next user message. The recap runs with the mode off and the earlier history still present. This requires a model and platform that support mid-conversation system messages.